**Q: I've got three MCP event streams running against a stdio server and everything lands on the same stdout. How am I supposed to tell which notification belongs to which subscription?**

Read the subscription ID in `_meta`. In the MCP Events extension (SEP-3415, created 2026-10-05), every `notifications/events/*` message includes the JSON-RPC `id` of the `events/stream` request that opened it, at `params._meta["io.modelcontextprotocol/subscriptionId"]`. This is the correlation key that the core protocol already defines for subscription streams.

A stream opened with `"id": 1` produces messages like this heartbeat:

```json
{"jsonrpc":"2.0","method":"notifications/events/heartbeat","params":{"cursor":"historyId_99850","_meta":{"io.modelcontextprotocol/subscriptionId":1}}}
```

Keep a map from request `id` to subscription and route on that value. It applies on any transport, but it matters most on stdio, where all streams share one stdout.